**Prompt review: asking Claude Cowork for a board deck**

*Draft:* "Summarize Q3 in a slide deck using my Slack and Drive."

This draft lacks the three things that a Claude Cowork prompt for a deck built from connected sources should contain.

**It states no decision.** Say what the deck has to support. Claude Academy's example anchors on one question, whether "the consolidation bet is paying off despite the churn," and closes with "Make an argument, not a summary."

**It gives no path.** Mentioning Slack and Google Drive, which are connected through connectors, tells Claude nothing about where to begin. A Slack channel, a Drive folder or an email thread can be the starting point. A project tracker or kickoff doc works well, since the people, channels and files it names become threads for Claude to follow. The example handles it this way:

> Start with the Q3 project tracker in my local files; it has the key people, channels, and documents. Follow each person across their channels, emails, and the documents they reference.

An added line such as "Check data against other sources" asks Claude to cross-check as it goes.

**It names no deliverables.** "A slide deck" leaves length and supporting files open. The example spells them out:

> Create a PowerPoint deck (12–15 slides) with speaker notes, an Excel data appendix, and a two-page Word brief.

A strong prompt still yields a first deck that is a draft to direct. One typical follow-up cuts 14 slides to ten without losing the argument, moves detail into the appendix, merges slides and updates the speaker notes to match.